A `PreToolUse` hook delivered from the Enterprise Admin Console can disable all of an organization's Claude Code hooks if it contains a value that Claude Code can't read. Claude Code then loads none of them, displays a settings error to the developer at each start, and lets the developer carry on without the hooks. For that reason, an organization that has a parent organization should try its hooks in one group's policy first. Console hooks need Claude Code 2.1.336 or later.